Six nearly identical terminal tabs are open on Noor's screen, each with its own Claude Code conversation. She renames the tabs by hand and still types into the wrong one.

A Claude Code status line can label each conversation. The status line is the bar at the bottom that displays what a configured script prints, using session JSON from stdin. `session_name` holds the custom name set with the `--name` flag or the `/rename` command when one exists, and otherwise the AI-generated session title. The default display name, such as `my-app-3f`, doesn't populate this field. When a session has neither a custom name nor an AI-generated title, the field is absent, so Noor falls back to `session_id`, the unique session identifier.

```bash
#!/bin/bash
jq -r '.session_name // .session_id'
```